**How a shell command finds Claude Code's trace**

A Bash or PowerShell command that Claude runs in Claude Code can attach its own spans to the trace by reading the context of the `claude_code.tool.execution` span from its environment. Hook commands and status line commands are also among those that receive trace context. Two conditions govern the default behavior: Claude Code's beta tracing must be active, and `ANTHROPIC_BASE_URL` must either have no value or point at the Anthropic API. The environment variable to read is `TRACEPARENT`.